**The @ reference in CLAUDE.md**

The @ symbol followed by a file path points Claude Code to documentation in your project. You write it inside CLAUDE.md, the Markdown memory file that Claude Code reads when a session starts. This example refers Claude to the project's README:

```markdown
## README.md

Please read if you need more info: @README.md
```

Use the same pattern, with the appropriate path, for other project docs you want Claude to reference.